**Keeping Claude Code telemetry opt-outs in a file**

Opt-outs for Claude Code metrics, error reports, `/feedback` reports and session quality surveys take the form of environment variables, and they do not have to live only in a shell. A user who sets `CLAUDE_CODE_DISABLE_NONESSENTIAL_TRAFFIC` to stop all non-essential traffic, or `DISABLE_TELEMETRY=1` to stop metrics, can record that choice in configuration. Every one of these variables can be checked into `settings.json`.